# Briefing: Yardi Virtuoso in the Claude marketplace

**What it is.** Yardi Virtuoso is a plugin listed in the Claude marketplace under the tagline "Real-time Yardi data & insights". According to its listing, the plugin provides secure, real-time access to Yardi data and tools through Claude.

**Who it is for.** The listing addresses professionals in three kinds of management: investment management, property management and asset management.

**What they can query.** These users put their questions in natural language, meaning ordinary words and sentences. Four subjects are named as open to such queries:

- financial models
- predictive maintenance insights
- market analysis
- portfolio data

**What kind of work it supports.** The listing describes three activities. Users can ask complex operational questions, they can explore strategic scenarios, and they can perform analysis. It adds that this happens without manual data extraction, so a user does not have to pull the data out by hand before working with it.

**What the answers rest on.** All of this work is, in the words of the listing, "grounded in accurate, enterprise-grade Yardi data". The descriptions "secure", "real-time", "accurate" and "enterprise-grade" are the listing's own claims about the plugin and the data behind it.